**Q: Is switching Claude models a legitimate fix for latency, or is that dodging the real work of fixing my prompt?**

It's legitimate. On Claude Platform, you can sometimes improve latency and cost more easily by choosing a different model than by changing the prompt. Anthropic's prompt engineering guide uses exactly this case to show that prompt engineering isn't the best solution for every success criterion or failing eval.

Note the word "sometimes": a model change is an option to weigh for speed and cost goals, and it carries no guarantee. The same guide assumes you have clearly defined success criteria and ways to test empirically against them, so use those tests to see whether a different model meets your latency or cost target.